# Reference scorecard: metrics for Anthropic's seven security projects

Anthropic's article "Seven security projects for defenders to start now," written by Cybersecurity Lead Michael Moore and dated December 18, 2026, describes longer-term work to harden organizations against AI-enabled attacks. Every one of the projects will take time, and Moore gives that as the reason to begin now. He asks teams to give each project three things: a named owner, a budget line, and a metric to track.

| # | Project | Suggested metric |
|---|---|---|
| 1 | Observability | How long it takes to answer the team's 10 incident questions |
| 2 | Estate map | The share of assets with a verified owner and a recent update |
| 3 | Resilience | How long it takes to rebuild a critical service from scratch |
| 4 | Patching | The median time from disclosure to a verified fix in production |
| 5 | Security review | The share of repositories with a required agent review and a current threat model |
| 6 | Incident response | The time from first alert to containment in the last real incident or live exercise |
| 7 | Post-quantum cryptography (PQC) | The share of systems covered by a cryptographic inventory |

The 10 incident questions are the ones a team would need answered in the first hour of an incident. Four of the metrics measure elapsed time, and three measure coverage as a share.

Moore advises taking a measurement of where the team stands today, even if the numbers will be unwelcome, and sharing the results with leadership and the board. In his view, an organization's own baseline is usually the most useful evidence in a budget request.